`token_type`, used as a `group_by[]` value on `GET /v1/organizations/analytics/cost` in Claude Platform's Usage and Cost Analytics API, shows the prompt cache split in money instead of tokens. Two sibling groupings answer other questions. Under `cost_type`, the charges `web_search`, `code_execution` and `session_usage` come back as rows of their own. Adding `service_tier` shows what already runs through batch processing. That last view is closed to Claude Enterprise organizations, which cannot split their reports by service tier.